Spotting changes like rising costs sooner became possible for Mercado Libre's finance team once it could preview the monthly financial close on demand rather than wait until month end, and the team reacted faster too. The close itself became a third shorter, and internal reporting improved. Anthropic's case study on the Latin American e-commerce and financial technology company attributes these results to Claude Cowork.